The Nevis MCP connector, which lets users work with the Nevis wealth management platform from Claude, handles comments with four tools:

```
nevis_create_note_comment
nevis_create_task_comment
nevis_update_comment
nevis_delete_comment
```

The first two create comments, one for notes and one for tasks. The remaining pair, `nevis_update_comment` and `nevis_delete_comment`, update and delete comments, and their names mention neither notes nor tasks.